The value-creation-plan skill, in the private-equity plugin of Anthropic's anthropics/financial-services repository, names five revenue growth levers for a portfolio company. Organic growth covers price increases, volume growth and market expansion. Cross-sell / upsell means selling new products to existing customers. New market entry covers geographic expansion, new verticals and new channels. Sales force effectiveness means hiring reps, improving conversion and shortening the cycle. M&A / add-ons refers to bolt-on acquisitions that add revenue and capabilities.